Either 745 or 974 extra input tokens show up when a Claude request includes file viewing and editing, and the model decides which. The lower number belongs to Claude 4.6 and earlier models, for example `claude-opus-4-6`. The higher number belongs to Claude Mythos Preview and to Claude 4.7 and later models, for example `claude-opus-4-7`. Both figures come on top of the base tokens, and both describe version `text_editor_20250728` of the text editor tool.